**Am I right that the Adaption plugin for Claude can expand a dataset and rework it for other markets, not just import it?**

Yes. The Adaption plugin, which connects Claude to an Adaption account for training-data and fine-tuning work, has several ways to change a dataset after it exists. It can augment one by adding synthetic rows, and these can be either domain rows or general rows. It can translate and localize rows for other languages and countries. It can also combine datasets, provided they are compatible with each other. When you want to take the data elsewhere, the plugin provides export links.